**Grading options for a small Claude API cost eval?**

Three come first, and you pick whichever is cheapest for your workload. You can diff each output against a golden answer (a known-correct response). A person can score each output on a short rubric. Or an automated checker can decide: tests pass, the JSON validates, the required fields are present. Code generation with an existing test suite suits the checker, for example, while questions with fixed answers suit a diff. A model-graded judge is acceptable when none of these is available more cheaply, but it makes its own API calls, so its cost needs approval like any other run.